**Ineligible customers, mixed uses and planned changes**

Some of the people you'd like to serve may not be eligible for Enterprise Frontier Safeguards (EFS) or for zero data retention (ZDR), which covers certain models. Your product may call on Claude in several ways, a recap and a chat for example. Or an upcoming change may alter what your customers can enter or see. For a developer offering EFS or ZDR, these are the three cases in which it matters most whether an offering is promptable (open-ended instructions and output) or non-promptable (one side or both reliably limited).